The whole sales team at a furniture maker reports on Monday that several shared Claude projects have vanished from their view. Ola, who handles the help desk, needs the list of affected projects rather than a dozen partial recollections.

One place to check is the Claude Compliance API activity feed. The `group_project_shares_revoked` activity records that an RBAC (role-based access control) group's project shares in one organization were revoked in bulk:

```
GET /v1/compliance/activities?activity_types[]=group_project_shares_revoked
```

Ola matches `group_id` to the sales group's tagged ID. The `revoked_count` field is the number of distinct projects whose share with that group was revoked, and the optional `claude_project_ids` array holds those projects' tagged IDs. The count is required while the array is optional, so an entry may state how many projects were affected without listing them. The `actor` field shows who did it.